**Labels for a help desk screen**

Rashid works on an IT help desk tool. His first version tracked invitations to the company's Anthropic organization with a single yes-or-no column for "joined," which cannot tell a waiting invitation from one that has lapsed.

The Claude API describes each invitation with an `OrganizationInvite` object, which the Create Invite endpoint (`POST /v1/organizations/invites`) returns. Its `status` field takes exactly one of four values: `accepted`, `deleted`, `expired` or `pending`. Rashid replaces his yes-or-no column with one that stores these four strings.

An excerpt of a response looks like this:

```json
{
  "id": "invite_015gWxCN9Hfg2QhZwTK7Mdeu",
  "status": "pending",
  "type": "invite"
}
```

The `pending` value has practical effects. A pending invite counts toward the member limit that Anthropic set for the organization, and inviting the same address while one exists fails with the 400 error `invite_already_exists`.